Excluded and unseen URLs look identical in the error output of Claude Platform's web fetch tool. Say `url_sources`, the parameter that restricts where fetchable URLs may come from, sets `user_input` to `{"type": "none"}`, and the user's message is the only place a link appears. The fetch fails just as it would for an address that was never mentioned in the conversation. Both situations produce one error code, `url_not_in_prior_context`.